**Server-side fallback support by model family**

Server-side fallback, the beta Claude Messages API feature that retries a refused request on another model, supports ten models in four families.

| Family | Model IDs |
|---|---|
| Fable | `claude-fable-5-2`, `claude-fable-5-1`, `claude-fable-5` |
| Mythos | `claude-mythos-5-2`, `claude-mythos-5-1` |
| Opus | `claude-opus-5-6`, `claude-opus-5-5`, `claude-opus-5` |
| Sonnet | `claude-sonnet-5-6`, `claude-sonnet-5-5` |

Each request needs the `server-side-fallback-2026-07-01` beta.